The Prior Authorization Review Skill in Anthropic's Claude for Healthcare plugin limits its recommendations in default mode to two outcomes, APPROVE or PEND, and never recommends DENY. A pended request leads to documentation requests, while an approved one receives an authorization number. The decision logic is not fixed: it is configurable in the skill's `rubric.md` file. Whatever the recommendation, it is a draft that a payer professional must review.